**claude-automation-recommender, Phase 1: Codebase Analysis**

Phase 1 of the `claude-automation-recommender` skill (Anthropic's claude-code-setup plugin) is called Codebase Analysis. Claude gathers project context with shell commands that detect the project type, check dependencies for MCP server recommendations, look for existing Claude Code configuration, and survey the project structure:

```bash
# Detect project type and tools
ls -la package.json pyproject.toml Cargo.toml go.mod pom.xml 2>/dev/null
cat package.json 2>/dev/null | head -50

# Check dependencies for MCP server recommendations
cat package.json 2>/dev/null | grep -E '"(react|vue|angular|next|express|fastapi|django|prisma|supabase|convex|stripe)"'

# Check for existing Claude Code config
ls -la .claude/ CLAUDE.md 2>/dev/null

# Analyze project structure
ls -la src/ app/ lib/ tests/ components/ pages/ api/ 2>/dev/null
```